**Getting an answer even when the credit doesn't apply**

A support chat built on the Claude API may prefer a reply at the normal price over an error. With fallback credit (beta), a retry after a refusal carries a credit token, and two things can go wrong: the token fails a check, or redemption is unavailable. The mode that serves the retry at the normal price in either case is `best_effort`. An application that would sooner stop gets a 400 error with nothing billed for the failed check, and a 529 error for unavailability, from the mode named `strict`.